A chess coaching app holds long conversations in which the model reasons through each position before commenting. It sends the whole history back on every turn. After moving from Claude Opus 4.1 to Claude Opus 5.6, the developer notices input token counts climbing faster as a game goes on.

One cause is how earlier reasoning is treated. That reasoning is stored in thinking blocks. Claude Opus 4.1 strips thinking blocks from earlier turns. On Claude Opus 5.6 they stay in context and count as input tokens, so the analysis of move ten is still part of the input at move thirty.

The coaching app's estimates of input size and cost were built on Claude Opus 4.1, where those blocks were removed. For Claude Opus 5.6, the developer should include thinking from previous turns when estimating the input of a long Messages API conversation.